Checking how full the context window is in Claude Science in Claude is done in a long chat, after Claude has summarized earlier messages. At that point you select **Compacted conversation**. This takes over the job of the Context usage feature from the old, closed Claude Science desktop app.